A first-year art teacher knows she is uneasy about students leaning on AI but has nothing written down that would guide a real decision. The ethics exercise in the Claude Academy course AI Fluency for K-12 Educators has her keep that concern in mind and complete three commitments in her own words. First, she states which decisions she will not delegate, meaning not hand to AI; the course's examples are final judgment, relational feedback and high-stakes evaluation. Second, she states when AI is useful to her or her students, such as to practice, explore ideas or get unstuck, without worsening the tension she named. Third, she states what she will do when unsure whether an AI use is ethical. Together the three form her personal ethical stance.